# Worked example: missing Claude Code features on a Windows laptop

Dana signs in to Claude Code with a claude.ai account on Windows, with Git Bash installed. Shell commands are running through Git Bash instead of the PowerShell tool, and she can't archive a session from the session picker.

**Finding the cause.** Both features depend on feature flags, which Claude Code fetches from Anthropic to turn some features on. Dana checks the situations where the fetch is skipped:

- `CLAUDE_CODE_DISABLE_FEATURE_FLAGS`, `DISABLE_TELEMETRY`, `DO_NOT_TRACK`, or `CLAUDE_CODE_DISABLE_NONESSENTIAL_TRAFFIC` holds a value that turns fetching off.
- The session uses a third-party provider, such as Amazon Bedrock, Claude Platform on AWS, Google Cloud's Agent Platform, or Microsoft Foundry, and no embedding host platform sets `CLAUDE_CODE_PROVIDER_MANAGED_BY_HOST`.
- It is a Claude apps gateway session.
- The VS Code extension started it while VS Code's telemetry setting was off.

She finds `DO_NOT_TRACK` set in her environment.

**Restoring PowerShell.** With fetching off, claude.ai and Console accounts on Windows with Git Bash don't get the PowerShell tool by default. One variable brings it back:

```powershell
$env:CLAUDE_CODE_USE_POWERSHELL_TOOL = "1"
claude
```

On a Windows machine without Git Bash, the tool would have stayed on.

**What remains unavailable.** While fetching is off, Dana can't archive from the picker, enable mobile push notifications in `/config`, upload her local repository with `claude --cloud`, use computer use from the CLI, or use channels. Saving an auto-compact window for cloud sessions from the terminal or VS Code is out, along with the You should know mod. The effort level keyboard shortcuts don't work with a Claude subscription or Anthropic API key.